A junior associate at a venture fund has been handed a whole sector and told to find which companies are most likely to raise money next. Opening each company profile in turn would take days, and he still would not know how to order them.

Crunchbase MCP, Crunchbase's Claude marketplace listing for private market data, forecasts events such as funding, acquisition or IPO. According to Crunchbase, every one of these predictions carries a confidence tier. Because each forecast comes with that tier, Crunchbase says a user can rank an entire market by likelihood instead of reading profiles one at a time. The associate could therefore order the sector by likelihood of funding and start at the top. Crunchbase states that the feature is powered by 15M+ predictions, refreshed weekly.